**Multiple-choice drill with answer key: Claude on Bedrock's `bedrock-runtime` endpoint**

All four questions concern Amazon Bedrock's `bedrock-runtime` endpoint, which offers Claude through the `InvokeModel` and `Converse` APIs.

**1.** A Java service uses Anthropic's SDK with this client. Where does its bearer token come from?

```java
AnthropicClient client = AnthropicOkHttpClient.builder()
    .backend(BedrockBackend.fromEnv())
    .build();
```

(a) A request parameter (b) The `AWS_BEARER_TOKEN_BEDROCK` environment variable (c) The model ID

**2.** This Rust SDK client will call `us.anthropic.claude-opus-4-6-v1`. What is missing?

```rust
let client = bedrock::ClientBuilder::from_env()
    .auth(bedrock::Auth::ApiKey("your-bearer-token".into()))
    .region("us-west-2")
    .build()?;
```

(a) Nothing (b) A second token (c) A version header

**3.** Which API endpoint is available? (a) Message Batches (b) Messages (c) Usage and Cost

**4.** How is Resumable Messages used? (a) As a beta through InvokeModel (b) It is unavailable (c) Through the Models endpoint

**Answers**

1. **(b).** `BedrockBackend`, from `com.anthropic.bedrock.backends.BedrockBackend`, is passed to `.backend(...)`, and its `fromEnv()` method picks up the token from `AWS_BEARER_TOKEN_BEDROCK`.
2. **(c).** The token and region lines are right, with `bedrock` imported from `anthropic::platforms::bedrock`. Claude Opus 4.6 is a model numbered 4.6 or lower, so the builder also needs `.default_header("anthropic-version", "bedrock-2023-05-31")`.
3. **(b).** The Messages API is supported. The Message Batches, Models, Admin, Compliance, and Usage and Cost endpoints are all absent from `bedrock-runtime`.
4. **(a).** Resumable Messages is offered in beta on this endpoint, and InvokeModel is the API that carries it. Option (c) names an endpoint that `bedrock-runtime` doesn't support at all.